Qonto's AI Lab, the 15-person team that built the AI agents in the Qonto app, also runs on Claude internally. According to Anthropic's case study on Qonto, the lab's engineers work in Claude Code daily. Its product and design teammates work mainly in Claude Cowork, along with Claude Design.